**Q: My handler grabs the first `tool_use` block and replies to it. That was fine before. What changes if Claude Fable 5.1 sends several calls in one response?**

Handling only the first block leaves the other calls unanswered. Walk all of `response.content`, act on each block whose type is `"tool_use"`, and take its arguments from `block.input`. In Python, with `FILES` as an in-memory dict of paths to contents:

```python
tool_results = []
for block in response.content:
    if block.type == "tool_use":
        path = block.input.get("path")
        found = path in FILES
        result = {
            "type": "tool_result",
            "tool_use_id": block.id,
            "content": FILES[path] if found else f"File not found: {path}",
        }
        if not found:
            result["is_error"] = True
        tool_results.append(result)
messages.append({"role": "user", "content": tool_results})
```

Every call gets its own `tool_result`, tied to it by `"tool_use_id": block.id`, and all of them travel in one user message.